A developer trying out prompts against the Claude API can work under lower rate limits, a release candidate should be tested under production-like limits, and customer-facing traffic calls for full rate limits plus monitoring. Claude Platform meets these three needs when an organization creates three separate workspaces, one for Development, one for Staging and one for Production, and configures limits on each. This pattern of workspace use is called environment separation.